**Comparison: Claude Startup Webinars and other Anthropic webinar series**

Claude Resources on claude.com groups webinars into series, and several of them name the audience that they serve. Claude Startup Webinars is the one for Claude Startups members. It runs live once a month, and in each session the Anthropic team and partners examine in depth a subject that startups are working through, such as evals (evaluations of how an AI system performs) or cost control. A session opens with a brief presentation and then moves to live Q&A. One of its listed sessions was "Building an AGI-Pilled Company," dated December 10, 2026; AGI stands for artificial general intelligence.

The page for Claude Startup Webinars also pointed to four other series, described as coming from Anthropic experts and the teams building with Claude in production.

| Series | Webinars listed | Audience or focus |
|---|---|---|
| Claude Startup Webinars | 2 | Claude Startups members |
| Guest Lecture Series: Leadership in Engineering | 4 | Leading engineering teams, roadmap decisions and career paths in the AI era |
| Claude in Production: Executive Briefings | 2 | Technology and security leaders running Claude safely at enterprise scale |
| Build faster with Claude on Google Cloud | 6 | Developers; a technical series from Anthropic and Google Cloud |
| From manual coding to multi-agent orchestration | 3 | Includes getting started with Claude Code in an hour |

Both Claude Startup Webinars and Claude in Production: Executive Briefings are described as live, but they address different people. The briefings speak to technology and security leaders about enterprise scale, whereas the startup series pairs a short talk with live questions and answers for Claude Startups members each month.